**Q: What's the bracketed part in a Claude Code notice like `bash blocked by auto mode · /permissions · Auto mode: [Data Exfiltration]`? Can I see the rule behind it?**

The text in square brackets names what auto mode's classifier matched when it denied the call. If that name is a rule built into Claude Code, pass it without the brackets to `claude auto-mode defaults --label` to print the rule's full wording. For a rule labelled Git Destructive:

```bash
claude auto-mode defaults --label 'Git Destructive'
```

Matching is a case-insensitive prefix on each rule's label. Broad policy names from the server-side classifier, such as `[Unauthorized Access]`, are only categories, and `claude auto-mode defaults` doesn't list their wording.